intent.md, in Claude Academy's AI-native SDLC playbook, is a short version-controlled file stating what is wanted, why, and under which constraints. It also links production back to the planning part of the software development lifecycle (SDLC). When a production metric leaves its normal range, that event becomes a new intent.md, and the new file restarts planning.